# How to write a first stdio server with MCP TypeScript SDK v2

These steps follow the Node/TypeScript guide in the mcp-builder skill of Anthropic's anthropics/skills repository. They produce a Model Context Protocol (MCP) server that communicates over stdio, meaning standard input and output.

**1. Install the packages.** A stdio server needs the server package and Zod, the library used for input schemas, plus the development dependencies.

```bash
npm install @modelcontextprotocol/server zod
npm install -D @modelcontextprotocol/client typescript tsx @types/node @types/express
```

A third command, `npm install @modelcontextprotocol/express @modelcontextprotocol/node express`, applies only to servers that use Streamable HTTP.

**2. Write a `createServer()` function.** It builds an `McpServer` with a name and version, registers tools on it and returns it.

**3. Register a tool.** `server.registerTool` has three arguments: the tool name, a config object and an async handler. The config holds `title`, `description`, `inputSchema` and `annotations`, and the handler returns an object with a `content` array.

**4. Pass the function to `serveStdio`.** The argument is the function `createServer`, not a server instance.

```typescript
import { McpServer } from "@modelcontextprotocol/server";
import { serveStdio } from "@modelcontextprotocol/server/stdio";
import * as z from "zod/v4";

function createServer(): McpServer {
  const server = new McpServer({ name: "example-mcp-server", version: "1.0.0" });

  server.registerTool(
    "example_greet",
    {
      title: "Greet",
      description: "Greet someone by name",
      inputSchema: z.object({ name: z.string().describe("Who to greet") }),
      annotations: { readOnlyHint: true }
    },
    async ({ name }) => ({ content: [{ type: "text", text: `Hello, ${name}!` }] })
  );

  return server;
}

serveStdio(createServer);
console.error("example-mcp-server running on stdio");
```

**5. Log to stderr.** The final line uses `console.error` because stdout carries the protocol on a stdio server, so log messages go to stderr.